Marcus manages identity systems for a university hospital's research arm. A Microsoft Entra tenant now appears connected to the group's Claude Enterprise organization, and he wants to confirm which tenant it is and what kind of Microsoft account signed in to connect it.

The event to look for in the Claude Enterprise audit logs is `org_entra_tenant_linked`, recorded when a Microsoft Entra tenant is connected to the organization. Three fields sit in its `event_info`:

- `entra_tenant_id`: the ID of the Microsoft Entra tenant.
- `signer_oid_hash`: a hash identifying the Microsoft account that signed in.
- `role_template_id`: the ID of that account's Microsoft Entra role.

An Owner or Primary Owner can get the logs with "Export logs" under Organization settings > Data and Privacy. Organizations using customer-managed encryption keys can't use that button and should read audit events through the Compliance API instead.